**How to prepare files for Claude for Manufacturing onboarding**

The `onboarding` skill of the Claude for Manufacturing plugin asks for a batch of plant documents at Step 2. Any number of files in any format is accepted, and Claude then asks only what the files leave unanswered. The request has four groups.

1. **Production and maintenance data.** Gather an MES (manufacturing execution system) or production export, the maintenance history or work-order dump from the CMMS (maintenance management system), an asset or equipment register, and a historian or sensor export if one exists.
2. **Quality.** Find a recent NCR (nonconformance report), a recent 8D or corrective action report, inspection records or FAI (first article inspection) reports, and the quality manual or an ISO / AS9100 / IATF certificate.
3. **Quoting and commercial.** Collect a recent quote sent to a customer, the standard supplier RFQ (request for quotation) package, standard supplier quality clauses and commercial terms, and a trade study or design memo.
4. **Plant setup.** Add the shift calendar or pattern, a part master / routing export, any machine classes, setup times or cutting data, and the approved supplier list.

Check the connectors before exporting anything. With NetSuite live, the part master / routing export is not needed. With Infor M3 live, only the part master drops off: M3 gives the plugin no routings, so the routing export is still requested. Maintenance history can be left out when a CMMS connector is live, a status shown as `live (custom)`.

None of this is mandatory. Saying "I don't have any of that" ends the step, and every later question is then asked directly. Files that turn up afterwards can still be used, because saying "Here's more" re-runs the step over the new files only.